The `authorization: Bearer` header carries the credential on cURL requests to the Claude Platform Admin API for customer-owned storage on Google Cloud Storage, a capability of Enterprise Frontier Safeguards (EFS, beta) that keeps Sealed Safety Data in your own bucket. Its value is an access token with the `org:admin` scope, which Anthropic's cURL examples read from the `$ANTHROPIC_AUTH_TOKEN` environment variable. The cURL option is:

```bash
-H "authorization: Bearer $ANTHROPIC_AUTH_TOKEN"
```